Yuki leads a small mobile team through a long refactor that breaks into many separate pieces. She has been starting a separate Claude Code conversation for each piece and keeping a spreadsheet of which one is doing what. Tracking it all has become a job of its own.

Projects in Claude Code address this shape of work. A project is ongoing work that Claude coordinates across parallel cloud sessions. The sessions run side by side in the cloud, and Claude does the coordinating that Yuki's spreadsheet was standing in for.

A project differs from a cloud scheduled task, which is a saved prompt, repositories and connectors that run automatically on a schedule, an API call or a GitHub event (in research preview). The two do connect: scheduled tasks created from a project show up in that project's **Scheduled tasks** view.